**The trust model of per-command allow lists in Anthropic Sandbox Runtime (srt)**

Anthropic Sandbox Runtime filters network traffic through a proxy. When a program registers an allow list for a single invocation with `registerCommandNetworkLists`, the proxy has to work out which invocation each connection came from. It reads this from the proxy username, a value presented by the client inside the sandbox. The invocation's `commandId` is thus the sole link between a connection and a list, which is why the srt README requires it to be unguessable: 128 bits of randomness or more, and never a counter, a timestamp or a value derived from the command.

The same design limits what the feature promises. Any sandboxed process presenting the id of another live invocation obtains that invocation's allows, so the README calls this "attribution, not a boundary between concurrent commands of one session." Its advice is to register immediately before spawning and to unregister once the child exits or fails to start, because a stale registration widens the window in which the id is worth presenting. Where no username exists, no list applies: if `network.httpProxyPort` names an external proxy, registration succeeds (with one line under `SRT_DEBUG`), yet connections are decided as though no list existed.

A per-command entry is also kept out of `network.*`. It is absent from `getConfig()` and `getNetworkRestrictionConfig()`, and a masked credential's default `injectHosts` scope, `network.allowedDomains`, stays the same size.

Finally, such hosts remain subject to the resolved-address check, and an IP literal in a per-command list earns no exemption. The check exists because lists match names, while whoever controls a permitted name's DNS, or any label under a permitted wildcard, chooses its addresses. Before dialing an allowed hostname directly, the proxy resolves it once, discards addresses in a denied set, and connects to a survivor without a second lookup.